**I was going to run a quick `openssl req -x509` with defaults for our replacement tunnel CA. Are there specific settings I should use?**

Yes. If you supply your own CA and key to a Claude Enterprise MCP tunnel, run this with OpenSSL 3 in a new, empty directory:

```bash
(umask 077; openssl req -x509 -newkey ec -pkeyopt ec_paramgen_curve:secp384r1 \
  -pkeyopt ec_param_enc:named_curve -nodes -sha384 -days 1825 -keyout ca.key -out ca.crt \
  -config <(printf '%s\n' '[req]' prompt=no distinguished_name=dn x509_extensions=ca \
    '[dn]' 'CN=MCP Tunnel CA' '[ca]' basicConstraints=critical,CA:TRUE,pathlen:0 \
    keyUsage=critical,keyCertSign,cRLSign subjectKeyIdentifier=hash))
```

The output is `ca.key`, an EC key on `secp384r1` with named-curve encoding, and `ca.crt`, a self-signed certificate using SHA-384 that lasts 1825 days and is named `MCP Tunnel CA`. Use this CA for the tunnel alone, since its key goes into the deployment.